**Many JSON objects, one tag name**

When Claude is told to write one JSON dictionary per item and wrap each in a separate XML tag with the same name, every tagged block has to be parsed on its own. The result is a Python list with one dictionary per block. In the Claude Cookbook's March 3, 2024 JSON mode recipe, a reply from `claude-haiku-4-5` stored in `message` held five `<athlete_name>` blocks, and a list comprehension over `extract_between_tags` parsed them:

```python
import json
import re

def extract_between_tags(tag: str, string: str, strip: bool = False) -> list[str]:
    ext_list = re.findall(f"<{tag}>(.+?)</{tag}>", string, re.DOTALL)
    if strip:
        ext_list = [e.strip() for e in ext_list]
    return ext_list

athlete_name_dicts = [json.loads(d) for d in extract_between_tags("athlete_name", message)]
```